`ant apply` is the Anthropic CLI command that syncs agents and environments kept as files in a repository. The recommended layout has them living in `agents/`, `environments/` and `claude-lock.json`. The command can be run by hand or from CI, and the resulting Claude API resources are inspected from a terminal with `ant`.